**An office-conversion script that broke in Cowork**

A grant administrator has Claude run a Python script in Cowork every month to convert reports and turn scanned images into PNG files. In December the script failed on its `import uno` line, and the image step couldn't find `pnmtopng`.

Claude Desktop v18.19841.1 (2026-12-01) changed the tools in Cowork's workspace in three ways:

- Scripts that import `uno`, `unoserver` or `pyoo` need `libreoffice-python` instead of `python3`.
- Word 2003 XML files can show as XML or fail to convert.
- The Netpbm tools, such as `pnmtopng`, were removed.

For the first error, the script has to run with `libreoffice-python` wherever it used `python3`. The image step has to be rewritten without Netpbm. She should also check the output for any report saved as Word 2003 XML, since its conversion may not succeed.